**Reasoning that lasts through tool calls and ends at the next question**

An agent on Claude Haiku 4.5 can run several tools in a row with its thinking blocks intact, then lose them, and take a prompt cache miss, when a person replies. The difference lies in what the user message contains. Tool results leave the current turn's reasoning in place, whereas anything else strips the earlier blocks, with the miss starting at the oldest one removed. This Claude API default, keeping only the turn in progress, is shared by Claude Sonnet 4.5, Claude Opus 4.1, Claude Opus 4 and Claude Sonnet 4 on platforms that continue to serve them.